Darius, a platform engineer, prefers to see where a project keeps its configuration before he lets any script create resources in his account. He is reviewing the Sentry autofix quickstart, which uses Claude Managed Agents to fix Sentry errors with pull requests.

He finds the definitions in `agents/issue-fixer/`. That directory holds the agent, environment and vault definitions, and the `ant apply` command from the `ant` CLI keeps them in sync. The vault is where Anthropic stores the Sentry credential that webhook-started sessions use.

The script that puts them to work is `agents/setup.sh`:

```bash
./agents/setup.sh
```

It runs `ant apply` first. Then, if the vault has no Sentry credential, it runs `npm run sentry-login` to obtain one. When a credential is already stored, that login step is skipped.